# Glossary: text that Claude sees and text that it doesn't (Claude Code 2.1.300)

Four additions from the October 14, 2026 release of Claude Code, version 2.1.300, dealt with where text appears and whether it reaches Claude.

**`virtualText`.** An addition to a mod's prompt decorations; a mod is an extension of Claude Code built from hooks and interface elements. The text was drawn inside the prompt box for you to see, yet it never became part of the draft or of the prompt you submitted.

**`$.ui.view`.** A mod call that changed what the main view showed. `$.ui.view({ agentId })` brought up an agent's transcript when you asked for it, and the empty form `$.ui.view({})` went back.

**`dir`.** A prop on a mod's `Text` element for right-to-left text. The release described its effect for Windows and for VS Code's terminal, where rows read right to left and aligned flush right.

**`claudeCode.attachSelection`.** A VS Code setting. Its job was to stop the text you had selected in the editor from being added to your messages.

**Slack voice clips.** A Claude Tag addition for Claude in Slack. What Claude read was Slack's transcript of the clip, in cases where Slack had one.

Someone who highlights code in VS Code while reading, and doesn't want that code in each message, is looking for `claudeCode.attachSelection`. A mod author who wants a visual hint in the prompt box that never gets sent is looking for `virtualText`.